**Endpoint timeframes from finished heart failure trials?**

*Need to know over what period earlier heart failure studies measured their outcomes. Can Claude pull that?*

Yes, through the ClinicalTrials.gov connector, which links Claude to the NIH/NLM trial registry. Ask for both the endpoints and their timing:

```
Analyze endpoints for completed heart failure trials - what timeframes do they use?
```

The word "completed" points the request at precedent studies that have already finished, and the closing question asks for the measurement timeframes attached to their endpoints. You can use the answer when choosing measurement timing for your own protocol. To look closely at one study afterward, give Claude its NCT identifier. The connector's `get_trial_details` tool returns that trial's primary and secondary endpoints with their measurement timeframes.